**We run our own proxy in front of Azure AI Foundry and want Claude Desktop traffic to go through it. Possible? Any risk I should know about?**

Yes. In Claude Desktop on 3P, version 2.110.0 or later, set the string key `inferenceFoundryBaseUrl` ("Azure AI Foundry base URL") to the full base URL of the gateway or proxy, path included. It replaces this address:

```
https://RESOURCE.services.ai.azure.com/anthropic
```

The risk concerns credentials. Requests to that URL carry whatever credential the app would send to Foundry: the user's Entra ID token, the API key or the helper script's output. Point the key only at a gateway or proxy that your organization runs. Keep `inferenceFoundryResource` set as well, naming the resource behind the gateway.